A developer building a two-player board game on top of Zoom video calls needs to tell the other player where a piece moved. A bare string such as `L"ping"` cannot carry coordinates cleanly, and she expects to add more kinds of messages later.

The Zoom Video SDK on Windows has a command channel for exchanging custom data between session participants. The command channel example in the partner-built Zoom plugin, in Anthropic's knowledge-work-plugins repository, recommends JSON encoding for structured data. It includes `<json/json.h>` and wraps every message in a root object with two fields, `"type"` and `"data"`:

```cpp
#include <json/json.h>

Json::Value root;
root["type"] = type;
root["data"] = data;
```

The `"type"` field names the kind of message, so a receiver can decide how to handle it, and `"data"` holds the values. In the example, a `"position"` message carries `x` and `y` inside `"data"`.